**Q: I've shipped products for years, and the worst part is always passing designs to engineers and getting back something different. Does anyone at Figma actually acknowledge that?**

Yes. Alex Mullans, a product manager at Figma, described that problem in Anthropic's case study on Figma's use of Claude. Mullans said, "The traditional handoff between design and development creates friction." The friction Mullans meant is the back-and-forth in which the developer returns saying "here's what I built," and it doesn't match the original vision. The case study says Figma's collaborative platform brings design and development closer together in order to maintain craft and quality throughout the entire process.